Who built this, before the treasurer uses it

The volunteer treasurer of a community choir has been asked by the board to stop keying in monthly account statements by hand. A fellow member mentioned a plugin that converts statements into spreadsheets, and the treasurer wants to tell the board who makes it and whether Anthropic has marked it in any way.

The plugin is Basic Money, in the Claude marketplace at claude.com/marketplace/plugins/basic-money. Its listing answers both questions. The maker is given as "Made by system operator", so system operator is the name to report as its creator. The listing also carries the label "Anthropic verified."

For the board minutes, the treasurer can write that Basic Money is made by system operator, is marked "Anthropic verified", and is described as turning bank, card and brokerage statements into spreadsheets, each one checked to add up.